**Token savings of 20 to 40 percent for requests with 10 to 49 tools**

A Claude API request that defines between 10 and 49 tools in its `tools` array sits in a band for which Anthropic has reported production traffic figures. Such requests typically use 20 to 40 percent fewer tokens once Claude can invoke tools from a script in the code execution container. How much a given application saves depends on the shape of its workload. The capability being measured is programmatic tool calling, which works with the `code_execution_20260120` version of the code execution tool and later ones.